**Why log output can disrupt a local MCP server**

Log lines printed to standard out interfere with protocol operation when a Model Context Protocol (MCP) server runs locally over the stdio transport, so such a server must keep its logging off stdout. The messages still have somewhere to go. The host application automatically picks up whatever a stdio server sends to standard error, which makes stderr the correct logging stream for this transport.